**Q: Claude Code scheduled tasks: timer only? Can I run one every five minutes?**

No on both counts. Despite the name, a Claude Code cloud scheduled task (a saved prompt, repository and connectors that run on Anthropic's infrastructure, currently a research preview) doesn't require a schedule. These triggers are available:

- a cron schedule, for example every morning at 9am
- an HTTP POST to the task's API endpoint, which lets your own code start a run
- a GitHub event, such as a new pull request arriving

A five-minute interval is out of range, because a recurring schedule runs hourly at most. If your job has to recur more often than once an hour, a cloud scheduled task is the wrong tool for it.